An employment attorney at a games studio returns to a plan for hiring in Canada that he began months ago and then set aside. Out of habit he types the command that starts a new project, then worries that it will replace his earlier work.

The `expansion-kickoff` skill in Anthropic's claude-for-legal employment-legal plugin covers this case. If a tracker file for the country already exists at `~/.claude/plugins/config/claude-for-legal/employment-legal/expansion-[slug].yaml`, the skill tells Claude to flag it with this message:

> "An expansion tracker for [country] already exists. Use `/employment-legal:expansion-update [country]` to update it, or confirm you want to start over."

He then chooses. Running `/employment-legal:expansion-update` with the country updates the existing tracker, while starting over requires his confirmation.